**Telling a state conflict from a bad request in the Compliance API**

Seeing `invalid_request_error` in a Claude Compliance API error body does not settle what went wrong, since two different statuses carry that type. The HTTP status code separates them. A 400 Bad Request is one possibility. The other is 409 Conflict, where the request was properly formed and authorized, yet the resource's present state blocks it. A client that branches on `error.type` alone would handle both alike, so test for status 409 to detect conflicts.